`agent.thread_message_sent` marks a thread messaging another thread in Claude Managed Agents (beta), yet it is not emitted when the primary thread consults its advisor, the model that gives mid-turn strategic guidance. `agent.tool_use` is not emitted for a consultation either, so neither event works as a detector. What a client does see is the advisor thread's lifecycle, typically beginning with `session.thread_created` and `session.thread_status_running`, along with an `agent.thread_message_received` event that delivers the advice.